An error requesting the environment key from a worker inside a Claude Managed Agents self-hosted, per-session container calls for two checks, and supplying `ANTHROPIC_ENVIRONMENT_KEY` is not the remedy. First confirm that the per-session secret, `work.secret`, reached the container as `ANTHROPIC_WORK_SECRET`. Then compare the worker's release against the versions that support secret-only operation:

- Go SDK: 1.72.0 or later
- TypeScript SDK: 0.125.0 or later
- Python SDK: 1.5.0 or later
- `ant` CLI: 1.32.0 or later